**An organization policy standing between your key and Anthropic's service account**

Verification of a customer-managed encryption key (CMEK) held in Google Cloud KMS can fail for a reason outside the key: the grant to Anthropic's service account was blocked. Check the grant by supplying the key name, project, location and key ring:

```bash
gcloud kms keys get-iam-policy <your-key-name> \
  --project=<your-project-id> \
  --location=<region> \
  --keyring=<your-keyring-name>
```

The organization policy known to block it is domain restricted sharing, and verification keeps failing until you add an exception.